Hookify applies changes to its rules immediately, and Claude does not have to be restarted for them to take effect. The plugin, listed in the Claude marketplace, keeps its rules as markdown files with YAML frontmatter. Those rules are custom behavioral guardrails that warn about or block unwanted behaviors such as dangerous bash commands or hardcoded credentials.